"Consistent across five orders," written from memory, can miss a sixth order, and that missed one tends to belong to the very customer being quoted. To prevent it, history figures such as total orders, orders for this customer, closed work orders and the date range are computed as filters over the data, and each lands in the figures block described in `shared/computed-figures.md` alongside the filter that produced it. Claude follows this rule when finding comparables under the quote-build skill of Anthropic's Claude for Manufacturing plugin.